Listing the Python registry's hostname as a permitted destination seemed like the obvious way to get an astronomy club's image-stacking libraries into the agent's container, yet the request still fails with a 400. The setup is a Claude Managed Agents environment, a reusable container template, that declares `packages` and uses deny-by-default `limited` networking. Under that policy, `packages` requires `allow_package_managers: true`. Putting the registry in `allowed_hosts` is not enough, and without the flag the request fails with a 400. The flag defaults to `false`, so the developer has to set it:

```json
{
  "networking": {
    "type": "limited",
    "allow_package_managers": true
  }
}
```

With the flag on, PyPI, npm and similar registries are permitted. `allowed_hosts` remains available, and optional, for other destinations that the agent needs, such as the club's own API host.